**Q: Migrating from the Claude API to Claude Platform on AWS. Which models lose the ability to take an effort change from a system message?**

Just the two Mythos models. Per-message effort is in beta for ten models on the Claude API and for eight on Claude Platform on AWS, and the difference is Claude Mythos 5.2 and Claude Mythos 5.1. These eight carry over:

- Claude Fable 5.2 and Claude Fable 5.1
- Claude Opus 5.6, Claude Opus 5.5 and Claude Opus 5
- Claude Sonnet 5.6 and Claude Sonnet 5.5
- Claude Haiku 5.5

Your Messages API requests still need the `mid-conversation-output-config-2026-07-01` beta header. Keep Claude Platform on AWS distinct from Amazon Bedrock when you check support, since Bedrock has its own lists: three models on Amazon Bedrock and six on `bedrock-runtime`.